**`include` and `exclude` on a telemetry destination's workspace list**

`include` and `exclude` are the two modes that decide what it means to add a workspace to a Claude API telemetry destination's workspace list. With `include`, the newly added workspace's spans start going to the destination. With `exclude`, the same action makes its spans stop going there. The request is identical in both cases, `POST /v1/organizations/telemetry_destinations/{destination_id}/workspaces/{workspace_id}`, so the mode alone determines the outcome.